**My client for Managed Agents on Amazon Bedrock listens only for `agent.tool_result`, since the agent is the one calling built-in tools. Some results never show up. Is the stream dropping them?**

More likely your handler is filtering them out. On the session event stream of the beta Claude API for Managed Agents on Amazon Bedrock (`GET /anthropic/v1/sessions/{session_id}/events/stream`), the result of a built-in tool call can arrive under either of two event types: `user.tool_result` or `agent.tool_result`. A client that watches only one of them misses whatever arrives as the other. Register a handler for both types, and treat each one as a possible result of a built-in tool call.